**Q: Examples of what Anthropic's clinical trial protocol skill asks when a drug's phase or the comparator isn't clear?**

The Clinical Trial Initialization Skill in anthropics/healthcare gives Claude sample questions for both cases. For a drug with an unclear phase, such as a "cancer immunotherapy", the examples ask which phase of trial is planned (Phase 1/2/3), whether the study is first-in-human or prior safety data exists, and what the target cancer type and line of therapy are. For an unclear comparator, meaning what the intervention will be compared against, they ask whether it is placebo, standard of care or active control, and whether existing treatments should be considered as comparators. Claude is told to ask such questions only when they are needed for protocol clarity.